**Q: We export our Claude sessions through OpenTelemetry, so the test output Claude pasted should already be in our observability stack, correct?**

Not by default. The OpenTelemetry export of Claude sessions leaves out prompts, responses, and tool output. Verification evidence, such as the output of `make test` or a build log that Claude ran and pasted, is logged in the session transcript and in the pull request's check run.

If your observability stack needs that evidence too, Claude Academy's AI-native SDLC playbook advises reviewing the content logging settings. Two cautions apply to those settings: they can capture sensitive data, and they can truncate long output.